Sending an alert or supplier email in the StockPilot workshop is meant to involve no delegation and no original composition. Claude takes values it already holds, puts them into the slots of a fixed template, and adds the result to the outbox file. Handing this work to a subagent, a separate agent called for a subtask, is explicitly ruled out. These instructions come from notify-templates, a skill in the anthropics/cwc-workshops repository that regards a notification as a template fill rather than creative writing.